**Worked example: summarizing a frequently revised PDF with Claude Opus 5.6 (Python SDK)**

A user wants the current revision of a paper that changes often. The web fetch tool retrieves pages and PDFs for Claude, but it caches results for performance and to avoid redundant requests, so a fetch might return an older version. The cache is managed automatically and its behavior may change. This request bypasses it:

```python
client = anthropic.Anthropic()

response = client.messages.create(
    model="claude-opus-5-6",
    max_tokens=4096,
    messages=[
        {
            "role": "user",
            "content": "Summarize the latest version of https://example.com/paper.pdf",
        }
    ],
    tools=[
        {"type": "web_fetch_20260309", "name": "web_fetch", "use_cache": False}
    ],
)
print(response)
```

`use_cache` needs `web_fetch_20260309` or later and increases latency when disabled. Microsoft Foundry deployments hosted on Azure support only `web_fetch_20250910`, so they have no cache bypass.

**Success.** The response holds a `web_fetch_tool_result` block with a `tool_use_id`. Its `content` is a `web_fetch_result` carrying `url`, `retrieved_at` (when the content was retrieved) and `content` (a document block). For a PDF, that document's `source` has `"type": "base64"`, `"media_type": "application/pdf"`, and a `data` string of base64-encoded content such as `"JVBERi0x..."`.

**The paper is too big.** If the PDF would take the request past the PDF page or size limits, the result is an error with the code `content_too_large`. PDFs and images already in the conversation count toward those limits, so removing them can help. The same code covers content that is not text, HTML or PDF and does not fit in the context window.

**The link serves another format.** The code may be `unsupported_content_type`. Text, HTML and PDF are supported, and more types can be added without notice, so the error is unreliable as a filter against other formats.